**Q: We use Claude in Slack. Can I see only what the scheduled and proactive activity costs us, separate from the rest?**

Claude in Slack is called Claude Tag, and its usage has spend categories you can filter on. In `GET /v1/organizations/analytics/cost_report`, the legacy cost report for Claude Enterprise organizations (API key with `read:analytics` scope), the `claude_tag_categories[]` filter accepts `dm`, `engaged`, `monitoring`, `proactive` and `scheduled`. Usage that has no category never matches the filter.

Adding `group_by[]=claude_tag_category` breaks the values out per category, so the two you care about appear as separate rows:

```http
GET /v1/organizations/analytics/cost_report?starting_at=2026-03-01T00:00:00Z&claude_tag_categories[]=scheduled&claude_tag_categories[]=proactive&group_by[]=claude_tag_category
```